When URLs overlap in search, Automations.app's Search Console Skills plugin for Claude offers a skill that weighs the overlapping URL evidence and designs a reversible editorial treatment decision. Its marketplace description says that it works without assuming cannibalization (pages from one site competing with each other) and without consolidating pages automatically. That skill is `sc-competing-url-treatment`.